Marta leads a team whose documentation drifts out of date and whose new issues sit unlabeled. She wants working examples to adapt instead of designing each GitHub automation from nothing.

The Solutions Guide for Claude Code Action collects ready-to-use automation patterns:

- automatic PR code review
- path-specific reviews, triggered on critical file changes
- external contributor reviews
- custom review checklists
- scheduled maintenance
- issue triage and labeling
- documentation sync
- security-focused reviews with OWASP-aligned analysis
- DIY progress tracking, which creates tracking comments in automation mode

Each solution includes complete working examples, configuration details and expected outcomes. Documentation sync, which keeps docs updated with code changes, and issue triage and labeling, which categorizes issues automatically, match Marta's two problems.